A page-not-found error greets a freelance developer who is prototyping an event notifier for a film festival. She created a standalone Claude Console organization for testing and opened its Compliance page to switch on event recording.

That page, `platform.claude.com/data-controls/compliance`, doubles as the eligibility check for the Claude Compliance API. If it shows a page-not-found error, or loads without a **Compliance API** section, the organization is not eligible for self-service enablement.

In an eligible standalone Claude Console organization, an organization admin enables the Compliance API. Test organizations get no shortcut, as they use the same enablement process as production ones. Order matters afterward: an Admin API key carries the `read:compliance_activities` scope only if it is created while the Compliance API is enabled, so the admin enables first and then creates a new key to query the Activity Feed.